To find extensions that never left their author's hands, a developer at a coffee roaster requests the recipients of each employee-made Claude extension and stops the moment a response has no rows.

That shortcut can mislabel a plugin. In the Plugins API for Claude Enterprise, the shares endpoint does return an empty list for a member-owned plugin that its owner has not shared. An empty page, however, is the whole list only when its `next_page` is `null`. With any other `next_page` value, the list is not yet known to be complete.

The Python SDK handles this when the result is iterated, fetching further pages automatically:

```python
client = anthropic.Anthropic()

found = False
for share in client.organization.plugins.shares.list("plugin_01Mr2wP7sU3aJ8vX5cY6nS9t"):
    found = True
    print(f"plugin_id: {share.plugin_id}")
```

If `found` is still `False` after the loop, the plugin has no shares. The call requires an Enterprise Admin API key with `read:plugins`.